How development work happens, what AI agents can accomplish, and what changes in business outcomes and organizational structures: these three questions organize Anthropic's predictions about agentic coding. They correspond, in order, to foundation trends, capability trends, and impact trends. Those are the three categories that hold the eight predicted trends in Anthropic's 2026 Agentic Coding Trends Report.